A graduate student named Tomás has downloaded an example project that promises automated research reports, and he is staring at a terminal with no idea what to type first.

His project is the Multi-Agent Research System, the Python `research-agent` demo in the `anthropics/claude-agent-sdk-demos` repository. Getting it running takes three commands: one installs the dependencies with `uv`, one puts the Anthropic API key in an environment variable, and one launches the agent.

```bash
# Install dependencies
uv sync

# Set your API key
export ANTHROPIC_API_KEY="your-api-key"

# Run the agent
uv run python research_agent/agent.py
```

Tomás replaces `your-api-key` with his own key. Once the agent is running, he types a request in ordinary language, for example "Research quantum computing developments in 2025". The system then researches that topic and builds a PDF report with charts.